**List Effective Spend Limits (Claude API)**

List Effective Spend Limits is an endpoint in the organization part of Anthropic's Claude API. It is called with the HTTP method GET:

```
GET /v1/organizations/spend_limits/effective
```

The endpoint lists two things for each member of the organization. One is the member's effective spend limit, and the other is the member's period-to-date spend, meaning the amount spent so far in the period. The Claude API reference documents it on the page titled "Effective", under the organization spend limits pages.